After a first round of automated edits on a museum tour video, Hana, who handles outreach for a local history museum, sees two problems. The pacing in the middle drags, and one title appears slightly earlier than she wants. She wonders whether she is stuck with the first result.

HyperFrames by HeyGen, the video editing connector in the Claude marketplace, gives her two ways forward. HeyGen's listing says users can view the edits and continue to iterate on them through Claude. It also says they can open HyperFrames' studio to fine-tune elements and the timeline manually.

Hana can use either route. She can view the edit and ask Claude for another pass on the slow middle part. For the title, she can open HyperFrames' studio and adjust that element and its place on the timeline by hand.